**Q: Some of our agent definitions pin their own model. Is there a way to make every Claude Code subagent run on one model regardless?**

Use the `CLAUDE_CODE_SUBAGENT_MODEL_FORCE` environment variable, which Claude Code 2.1.257 added. It applies the model named in `CLAUDE_CODE_SUBAGENT_MODEL`, or the main model, to every subagent. A subagent is a worker that runs inside your session. With the variable in effect, Claude Code ignores two kinds of model override: per-spawn overrides, given when a particular subagent is started, and overrides written into an agent definition. The models pinned in your agent definitions are therefore set aside.